# Async tools on the Messages API and in Claude Managed Agents

Async tools let Claude continue working while a slow tool call is still running. Anthropic launched the feature on December 9, 2026, in two places, and the setup differs between them.

## On the Messages API

Your application answers the slow call right away with a `tool_result` block whose `status` is `"running"`. The relevant field of that block is:

```json
{ "status": "running" }
```

On a model that supports async tools, Claude keeps working after it receives this block. Your application sends the tool's actual result once it is ready.

Claude may run out of other work before the result arrives. The wait tool covers that case: you declare it in `tools`, and Claude calls it when it has nothing else to do or say until a result comes in.

Support depends on the platform and the model. On the Claude API, code can check a model by reading its `capabilities.async_tools.supported` value from the Models API. The types for async tools come with the latest version of the SDK, so update the SDK to get them.

## In Claude Managed Agents

The Managed Agents version is in beta. With it, the agent can keep working and respond to your messages while its tool calls run. You turn it on when you create a session, by setting this field:

```json
{ "async_tools": {"type": "enabled"} }
```

Turning it on changes how your client answers tool calls. Read the "Async tools in Claude Managed Agents" guide before you enable the setting for an existing client.